`deployment_run.failed`, `deployment.paused`, and `vault_credential.refresh_failed` are webhooks in Claude Managed Agents (beta). The two deployment webhooks are where you see scheduled runs that fail to start a session. The vault credential webhook covers a different problem: MCP OAuth credentials that cannot refresh. Subscribe to the ones that match what your deployment uses, and check each delivery's signature.